**Leaving out unused folders and naming files in a Claude Code plugin**

A Claude Code plugin that has slash commands but no agents, skills or hooks needs a `commands/` directory and can omit the other three, because component directories should be created only when the plugin uses them. Whatever directories and files the plugin does contain should have lowercase, hyphen-separated names, the style called kebab-case, as in `api-testing/` or `test-runner.py`. These two instructions appear among the critical rules of `plugin-structure`, a skill published in the plugin-dev plugin of the anthropics/claude-plugins-official repository.